**Getting answers about open deals before a Monday review**

On Sunday evening, Tomás, an account executive at a dental equipment supplier, is preparing for the weekly review with his manager. His company uses Nooks, and he wants to ask plain questions about where his open deals stand and what came up on recent calls, without leaving Claude.

The Nooks plugin in the Claude marketplace is meant for this. According to its listing, users can "Ask about your deals, calls and pipeline in Claude, grounded in your Nooks data." Grounded means that the answers rest on what Nooks holds for him, which is why the plugin suits questions about his own accounts.

Tomás goes to claude.com/marketplace/plugins/nooks, selects "Add to Claude", and then asks his questions in Claude. The three subjects that the listing names are deals, calls and pipeline.